Claude Tag Activity Feed events include one that a change to a Bundle's repositories records. The repositories are the GitHub entries on a Claude Tag Bundle: a write access list and a read-only list, which give Claude access wherever the Bundle is attached in Slack. Moving `acme/api` from write access to read-only is an example of such a change. The Activity Feed events reference is the place to look up that event. The Claude Tag API used to manage these lists is in beta, for Claude Enterprise organizations only.